**Q: Is the Windsor.ai for Search Ads plugin basically one generic report, or does it have anything specific to search advertising?**

It has tools built for search ads. Windsor.ai's plugin for Claude offers per-platform reports, a search terms report and a wasted spend report. With these, you can find search terms and ad groups that spend money without converting. You can also check Quality Score, impression share and budget pacing, and you can compare campaigns against each other. The platforms that Windsor.ai for Search Ads reports on are Google Ads, Microsoft Ads (Bing Ads) and Yahoo! JAPAN Ads.